A nightly job sends the same product manual to `claude-opus-5-6` through the Claude Messages API, with the prompt caching marker `cache_control` on the manual's text block. Its author wants to confirm that the calls are hitting the cache. The place to look is the JSON response of each call: inside its `usage` object, two fields are read for this check, `cache_creation_input_tokens` and `cache_read_input_tokens`.

```bash
created=$(echo "$response" | jq -r '.usage.cache_creation_input_tokens')
read_tokens=$(echo "$response" | jq -r '.usage.cache_read_input_tokens')
```